# Worked example: Cowork loses a package registry after a move to the unified HIPAA configuration

An organization on a Claude Enterprise plan moves from the earlier HIPAA configuration, which covered Claude Code (local mode) and Cowork (local mode), to the unified one. Afterward, a member's local Cowork task in Claude Desktop can still search the web, but its shell commands can't reach a package registry.

**Why did registry access stop?** Cowork's shell commands run in a virtual machine (VM) on the member's computer. Applying the unified configuration switches off **Allow network egress** unless an Owner accepted its terms, and a move from the earlier configuration counts. No Owner here had accepted them. Other settings may have been switched off too, so the Owner reviews those as well.

**What does the Owner change?** In **Organization settings > Capabilities**, under **Code execution**, the Owner turns the toggle on, picks a preset under **Domain allowlist**, and enters the registry's domain in **Additional allowed domains**. **All domains** isn't an available choice under the HIPAA configuration.

**What if All domains had been left selected?** An organization that applies the HIPAA configuration in that state gets a VM that reaches only `anthropic.com` and `claude.com` hosts, plus its OpenTelemetry collector if Cowork monitoring is set up. The registry entry would do nothing until the Owner selected another **Domain allowlist** option.

**Why did web search continue?** Cowork follows the organization's web search setting, which the HIPAA configuration doesn't alter. To end search in both chat and Cowork, an Owner would turn off **Web search** under **Data sources** on the same settings page.